**Claude Java SDK: print text live and still end up with the full message, one pass. Possible?**

Yes. Narrow the event stream down to text deltas (the small pieces of text that arrive as the reply is generated) and put an accumulator in front of that filtering:

```java
MessageAccumulator accumulator = MessageAccumulator.create();
try (StreamResponse<RawMessageStreamEvent> streamResponse = client.messages().createStreaming(params)) {
    streamResponse.stream()
        .peek(accumulator::accumulate)
        .flatMap(event -> event.contentBlockDelta().stream())
        .flatMap(deltaEvent -> deltaEvent.delta().text().stream())
        .forEach(textDelta -> System.out.print(textDelta.text()));
}
Message message = accumulator.message();
```

The first `flatMap` keeps content block delta events, the second keeps the deltas that carry text, and `forEach` prints each one. Because `.peek(accumulator::accumulate)` comes before both `flatMap` calls, the `MessageAccumulator` sees every event and can build the final message. Drop the accumulator lines if you only want the printing.